Anthropic's clinical-trial-protocol skill, part of the anthropics/life-sciences repository, describes two missing-data methods that rest on the MAR (missing at random) assumption. MMRM, the Mixed Model for Repeated Measures, is described as suited to continuous endpoints measured at multiple timepoints, and it includes all data without imputation. Multiple imputation is described as MICE (multiple imputation by chained equations) or a similar method, run with 20-50 imputations whose results are combined via Rubin's rules.